A developer tuning a customer-feedback agent wants per-tool settings for an outside server. She drafts entries with her own description and timeout fields, and prefixes every tool name with the server's name.

Claude Managed Agents (beta) uses a narrower shape. The `mcp_toolset` entry, which covers the tools exposed by a Model Context Protocol (MCP) server, supports a `default_config` object and a `configs` array. Each `configs` entry accepts only three fields: `name`, `enabled`, and `permission_policy`. The `name` is the bare tool name as the server reports it, so her prefix has to go along with the extra fields.

```json
{
  "type": "mcp_toolset",
  "mcp_server_name": "github",
  "default_config": { "enabled": false },
  "configs": [
    { "name": "add_issue_comment", "enabled": true }
  ]
}
```

Here the server is identified once, in `mcp_server_name`, and the tool appears simply as `add_issue_comment`.